To register a Google Cloud KMS key as a customer-managed encryption key (CMEK) on Claude Platform, go to the Data retention page in the Claude Console. You may not see the place to add keys right away. In that case, switch the dropdown menu at the top of the page to **Organization**, then look for the heading **Encryption keys**.